Passport & ID Photo, a Claude marketplace plugin that makes passport and ID photos from pictures in a MegaScenes library, can produce more than the photo itself. It also offers a print sheet, which is optional. The listing gives two sizes for that sheet, 4x6 in or 10x15 cm.